The `admin` role is one of the requirements for turning on risk detection, the feature of self-hosted Claude Managed Agents that checks agent sessions for risks. The person doing the setup in the console needs that role. The server also has to run a self-hosted Claude Managed Agents release that includes risk detection. If the installed release doesn't include it, upgrade the server to one that does.